Marcus runs IT for a small architecture firm and touches Terraform only a few times a year. He wants a known working block to copy, one that switches on the Compliance API for the firm's Anthropic organization, so that he doesn't have to piece it together from a schema.

The reference page for the `anthropic_compliance_settings` resource in the Anthropic Terraform provider gives exactly that example:

```terraform
resource "anthropic_compliance_settings" "example_compliance_settings" {
  state = { enabled = {} }
}
```

The first quoted string is the resource type, which governs whether the Compliance API is turned on for the organization. The second, `example_compliance_settings`, is the name the example gives the resource. The block needs only one line inside because `state` is the resource's single required argument. Its `enabled` attribute has no fields, which is why Marcus sees empty braces after it.